**Q: How does a plugin slash command pull one value out of the user's local settings file?**

With a short shell pipeline, in the configurable-command template from the marketplace guide of the plugin-dev plugin's command-development skill for Claude Code. The settings sit in the YAML frontmatter of `.claude/plugin-name.local.md`. An `if [ -f ... ]` check confirms that the file exists, then `grep` finds the setting's line, `cut` takes the part after the colon, and `tr` strips the spaces. The template repeats this for `color` and `max_results`. Trimmed to the `verbose` setting, it looks like this:

```bash
if [ -f ".claude/plugin-name.local.md" ]; then
  VERBOSE=$(grep "^verbose:" .claude/plugin-name.local.md | cut -d: -f2 | tr -d ' ')
  echo "✓ Using user configuration"
else
  echo "Using default configuration"
fi
```